Dropping the cap that a scheduled deployment places on its runs is not a one-way step in Claude Managed Agents (beta): unlike a session, the deployment accepts a new budget afterward. The request expresses removal as a null. PHP passes `requestOptions: ['extraBodyParams' => ['budget' => null]]`, Rust `.budget(Nullable::Null)`, Java `.budget(Optional.empty())`, and Go `Budget: param.NullStruct[anthropic.BetaManagedAgentsBudgetLimitParam]()`. Ruby writes `budget: nil`, C# `Budget = null`, TypeScript `budget: null`, Python `budget=None`, and the CLI `--budget null`. In JSON it is `"budget": null`.